How does a developer at a craft-supplies marketplace know it's safe to retire an old signing authority? Three deployments connect Claude to the seller tools, and one of them sits idle.

A Claude Enterprise MCP tunnel has two conditions for revoking a certificate authority (CA). No CA replacement is under way, and each install passes a tool call test on the CA that stays. A replacement that stopped at the limit of two CAs doesn't count as under way.

Some installs need no test: one whose CA is revoked or expired, and one that serves no requests, like the idle deployment here. Their CAs still stay on the in-use list that an Owner compares with **Certificates**. The checks matter because requests fail immediately on an install that still uses a revoked CA. A research preview tunnel must run release 3.0.0 or later for these rules.